An operations engineer runs a Model Context Protocol (MCP) server on the older way of connecting over HTTP, and it also asks clients for model completions with extra context attached. His notes from April 2026 list both as "going away, date unknown", and a new colleague asks why.

SEP-2596, the MCP lifecycle policy created on 2026-04-17, recorded the situation at that time. The HTTP+SSE transport was described as "deprecated" in the Streamable HTTP backwards-compatibility guidance, with no stated removal date. The `includeContext` values `"thisServer"` and `"allServers"` were labeled "soft-deprecated" in `sampling/createMessage` and in `schema.ts`, with a note that they "may be removed in future spec releases."

SEP-2596 cited both as ad hoc handling, and it reclassified "soft-deprecated" uses as Deprecated. Later protocol changes are not reflected in it, so he should update his notes from the current MCP specification and its changelog.